**Provider-independent per-user metrics for Claude Code**

To see how many tokens each developer used in Claude Code, what that cost, and which tool activity took place, no matter which provider serves the requests, collect the metrics at the developers' machines. Each machine exports them to the organization's own observability stack. This is useful on Amazon Bedrock, Google Cloud's Agent Platform, and Microsoft Foundry, because Claude Code doesn't send metrics from those clouds to Anthropic. The mechanism that does this exporting is OpenTelemetry.